**My Claude Code hook exited 0, so why was its deny decision ignored?**

*The script ran cleanly, printed JSON, and the tool call went through anyway with a "hook failed" line. What happened?*

Your JSON most likely couldn't be parsed or failed schema validation. With exit 0, or any code other than 2, that makes the run a non-blocking error rather than a success, so your fields are not applied. The action then goes ahead, unless the hook is one whose failure blocks the action, such as a hook with `onFailure` set to `"block"`. Look under the `<hook name> hook failed` notice: it carries the parse or validation message, which you can use to correct the output. Events such as `WorktreeCreate` have separate exit code rules.